An organization owner looking for per-member, per-product, or per-model figures on chosen days takes two navigation steps in the Claude government organization admin portal. The first is the path **Usage > Analytics**, which opens the **Analytics** page. The second is selecting the tab beside **Overview**, labeled **Breakdown** and in beta.